The Google managed version of Claude Models on Google Cloud relies on user profiles held in an Anthropic organization on another platform. You create them in an organization on the Claude API, or in one on Claude Platform on AWS as the alternative, where profiles don't always report restrictions or bans. A profile's ID attributes a request to an end customer, and on this platform it travels in a header and not in the request body:

```
anthropic-user-profile-id: uprof_011CZkZCu8hGbp5mYRQgUmz9
```